**Decision guide: investigating a problem with the CockroachDB plugin for Claude Code**

The CockroachDB plugin for Claude Code offers several routes into a performance or design question: direct prompts, a DBA (database administrator) agent and structured skills. This guide matches situations to them.

**A specific slow query has an EXPLAIN plan to examine.** The plugin's listing suggests the prompt "Analyze the EXPLAIN plan for this slow query and suggest indexes".

**The cause is unknown and a deeper investigation is wanted.** For autonomous deep-dive diagnostics, the listing recommends the DBA agent. Its example prompts are "Diagnose why this query is slow" and "Check my cluster health and recommend improvements". The listing describes this specialized agent as having deep knowledge of CockroachDB distributed SQL internals, and diagnosing performance issues and analyzing query plans are among its stated jobs.

**The concern is schema design.** Reviewing schema designs is another of the DBA agent's purposes. A suggested prompt on this theme is "Review my schema for write hotspot risks". To see the current layout first, "List all tables in my database and describe their schemas" is also suggested.

**The cluster is going multi-region.** Planning multi-region deployments falls within the DBA agent's remit, and the listing offers "Help me plan a multi-region deployment for this cluster" as a prompt.

**The question is about ranges, fingerprints or current activity.** The observability and diagnostics skills apply here. They handle range distribution analysis, profiling of statement and transaction fingerprints, and triage of live SQL activity.